To price a job, a translation agency's quoting tool needs word counts across a few hundred text files, sorted from longest to shortest. Its developer started writing a custom function that would take a command line from Claude and run it on the agency's own machine.

The Claude API already offers shell access inside a sandbox. `bash_code_execution` runs shell commands in the code execution container on Anthropic's infrastructure. It needs no declaration of its own; Claude gains access to it automatically once the code execution tool is in the request's `tools` array:

```json
{
  "type": "code_execution_20260120",
  "name": "code_execution"
}
```

Command output appears in the response in a `bash_code_execution_tool_result` block, and its `return_code` shows success or failure. The commands run in an isolated container without internet access, so the text files have to be uploaded rather than downloaded by a command.